**I'm building a model picker that shows each option's limits. For Claude Sonnet 5.5, do I have to type the numbers in myself?**

You don't. The Models API lets you query limits and capabilities programmatically, so your picker can look them up in code instead of carrying values you typed in. On the Claude API, the model's ID is `claude-sonnet-5-5`.

As a reference while you build the display, Claude Sonnet 5.5 has a 1M-token context window and a 128K-token max output on the synchronous Messages API. It takes text and images as input and returns text.